A clear project vision, an honest risk assessment, contingency plans, communication materials ready, and confidence in problem choice are the five things a scientist is expected to have right after finishing one research-planning workflow from Anthropic. They are stated as expected immediate results, tied to completing the workflow. The workflow that names them belongs to the skill called scientific-problem-selection, found in the bio-research plugin of the knowledge-work-plugins repository on GitHub.